**Trying out a server's instructions before release**

Samir is a QA engineer at a logistics firm. A developer has handed him a Model Context Protocol (MCP) server containing new ready-made instructions for Claude, and he is about to write a throwaway client just to call them and see whether they work.

These instructions are MCP prompts, pre-built sets of messages that a server returns when a client requests them, and they can be tested with the MCP Inspector. The procedure has three steps:

1. Navigate to the Prompts tab in the MCP Inspector.
2. Select the prompt to test, for example one named `format` that rewrites a document in Markdown.
3. Provide any required parameters, such as a `doc_id` identifying the document.

The Inspector then shows Samir the messages that the prompt will send to Claude.